**Q: Claude Code keeps telling me `aws` has no credentials. I've logged in again three times now. Is my session expiring?**

If Bash sandboxing is on, another login won't help. Claude Code then runs Claude's shell commands in a sandbox that hides saved credentials by default, so `aws`, `gcloud`, `az`, and `vault` can report missing credentials while you're logged in. On macOS, `gcloud` can show the same problem as `gcloud failed to load`.

The fix depends on the tool. For commands such as `aws` and `vault`, add the tool's location to `sandbox.filesystem.allowRead` in your user settings, which lets any sandboxed command read it. For `gcloud` and `az`, add the specific commands you need to `sandbox.excludedCommands`, which runs them with your full access.